Name, comment text and version notes are three ways an AI assistant can look for a file, and a citation to the exact version, change or comment shows where its answer came from. Search and citation of this kind are what Rockhopper MCP provides for files enrolled in a Rockhopper workspace. The capability is described on Rockhopper's page in the Claude marketplace on claude.com.